**Q: LlamaIndex `ReActAgent` with Claude: where's the answer string after `agent.chat()`?**

It's in `response.response`. `agent.chat()` returns an object, and the `response` attribute of that object holds the final answer text. The Claude Cookbook's LlamaIndex ReAct agent tutorial (Python, published March 2, 2024, configured with Claude Opus 5.5) reads it that way and renders it in the notebook as HTML at a 20px font size:

```python
from IPython.display import HTML, display

response = agent.chat("What was Lyft's revenue growth in 2021?")
display(HTML(f'<p style="font-size:20px">{response.response}</p>'))
```

Here `agent` is a `ReActAgent` built over query engine tools for 10-K filings. In the tutorial's output, the rendered paragraph contains just the answer about Lyft's revenue, without the Thought, Action and Observation lines of the agent's trace.